Kodif emphasizes building explainable interfaces, meaning ones that let human operators understand and monitor AI decisions. The customer support automation platform, which uses Claude in Amazon Bedrock, shows detailed reasoning for every AI action. According to Anthropic's case study, this lets support teams debug issues and improve their knowledge base in real time, and it moves support agents from repetitive tasks toward enhancing AI systems and handling complex customer needs.